**As an admin, which Claude Code keys let me control plugin marketplaces and channels across the organization? Can a shared project settings file carry them?**

Three keys cover this, and a project file can't carry any of them. They work only in managed settings, which your organization deploys.

- `blockedMarketplaces` blocks plugin marketplace sources for the organization.
- `disableCommandPluginSources` blocks plugins that install by running a command declared by the marketplace.
- `channelsEnabled` allows channels for the organization.

The first two block different things. Pick `blockedMarketplaces` when the concern is where plugins come from, and `disableCommandPluginSources` when the concern is an install method that runs a marketplace's command. None of the three belongs in `~/.claude/settings.json`, `.claude/settings.json` or `.claude/settings.local.json`.